Messages API core patterns are the recurring techniques for working with Claude through the Claude API. Three of them are named for newcomers on Claude Platform: multi-turn conversations, system prompts and stop reasons. That list is partial, since the Messages API has other core patterns as well. The quickstart's first request sends a single user message and prints the text that comes back, so these three topics are left for the follow-up guide, which is titled "Using the Messages API".